**Checklist request: what do I need to line up before enabling Compaction on the Claude API?**

Four items cover it.

1. **Trigger config.** Compaction is set up with a trigger config, so learn the ways it can be triggered and decide how yours should be configured.
2. **Model.** Compaction has a set of supported models. Confirm that the Claude model you call is among them.
3. **Beta headers.** The feature has beta headers, so identify the ones that apply to your requests.
4. **Streaming.** Compaction can be used while streaming. If your app streams responses, review how streaming works with compaction and test that path too.